The lead developer of a genealogy site is writing a cheat sheet for teammates who keep asking which tracing knobs exist for their Claude calls and which can be changed without touching code. The team works in Python and C#.

The Anthropic SDK offers six OpenTelemetry settings that decide what its spans (per-request trace records) contain and where they are sent. The Python names are:

| Setting | Environment variable |
| --- | --- |
| `traces.content_mode` | `ANTHROPIC_OPEN_TELEMETRY_TRACES_CONTENT_MODE` |
| `traces.max_content_bytes` | `ANTHROPIC_OPEN_TELEMETRY_TRACES_MAX_CONTENT_BYTES` |
| `conversation_id` | none |
| `tracer_provider` | none |
| `propagation` | `ANTHROPIC_OPEN_TELEMETRY_PROPAGATION` |
| `open_telemetry` | `ANTHROPIC_OPEN_TELEMETRY` |

Four have a variable, while `conversation_id` and `tracer_provider` are set only in code. Her sheet carries two cautions. The C# SDK has no `propagation` option. Passing `open_telemetry` (`OpenTelemetry` in C#) to a client overrides that option's environment variables as a whole, so omitted nested keys take their defaults.